Oskar builds tabletop game scenery as a hobby and owns a 3D printer, but modeling in Blender is the slow part. When he asks an AI chat application for a ruined tower, he gets written modeling steps that he must carry out click by click.

The Model Context Protocol (MCP) can close the gap between instructions and action. MCP is an open-source standard for connecting AI applications to external systems, so that they can access information and perform tasks. Among the uses it can enable, AI models can create 3D designs on Blender and print them out using a 3D printer. For Oskar, Blender and the printer are the external systems. He would use an AI application that supports MCP, connect it to them through the protocol, and ask for the tower to be created in Blender and then printed.